Halfway through building a craft brewery's recipe assistant on Claude Managed Agents, Dmitri gets a new request: brewers want to see which line of a batch log backs each answer about fermentation times.

The Claude Platform feature that returns the exact passages supporting each claim is citations. It is not available in Claude Managed Agents, so Dmitri sends these questions through the Messages API, where citations are available for all models. He passes the log as a `document` block and turns the feature on, here with the Python SDK:

```python
client = anthropic.Anthropic()

response = client.messages.create(
    model="claude-opus-5-6",
    max_tokens=1024,
    messages=[
        {
            "role": "user",
            "content": [
                {
                    "type": "document",
                    "source": {
                        "type": "text",
                        "media_type": "text/plain",
                        "data": "Batch 14 fermented for nine days. It was dry-hopped on day six.",
                    },
                    "title": "Batch log",
                    "citations": {"enabled": True},
                },
                {"type": "text", "text": "How long did batch 14 ferment?"},
            ],
        }
    ],
)
```

Text blocks in the response can carry a `citations` list, and each entry's `cited_text` holds the supporting passage for the brewers to read.